Three ordered cases decide what a connector's authorization server does after it saves Claude's authorization request in sign-up with Claude (beta), and the first that fits applies:

1. The person is logged in to the product.
2. The request has `idp_hint=claude`.
3. Neither is true.

Case 1 sends the person on to the permission screen, where they allow an OAuth client such as Claude to access their account. The server may instead treat a logged-in person as logged out.